A service that sizes every incoming prompt before passing it to Claude pays nothing for those size checks. What it has to plan around is throughput: only a certain number of checks are allowed each minute, and that number follows the usage tier. These terms apply to token counting, the Claude API feature exposed as the `messages/count_tokens` method. A team that outgrows its requests-per-minute allowance can ask for a higher limit.